**Questions and Answers: Security and Architecture Reading for Claude Cowork**

**Which guide covers security best practices?**
Read "Claude Cowork and unified Claude security best practices." As the title shows, it addresses both Cowork and unified Claude.

**Our Enterprise organization wants to set up the new unified Claude experience. Where do we look?**
The Help Center has an article for this: "Set up and manage the new unified Claude experience for your Enterprise organization."

**Is there a guide to the security architecture of Cowork on the desktop?**
Yes. It is called "Claude Cowork Desktop Security Architecture."

**What should an administrator read about monitoring Cowork?**
The guide for that subject is the "Cowork monitoring reference."

**We run Cowork on a third-party platform. What applies to us?**
Two guides are written for that case. "Cowork on third-party platforms" covers the topic generally, and security has a separate document, "Claude Cowork Security Overview (Third-party platforms)."

**Why do two architecture overviews appear for Claude for Excel, PowerPoint, and Word?**
The overview is published in two versions under the shared title "Claude for Excel, PowerPoint, Word: Architecture Overview." One is labeled "Anthropic first party" and the other is labeled "Third party platforms." Check the label in parentheses and choose the version that matches how your organization runs Claude.